An architect named Lena asked Claude in her studio's Slack channel to assemble a project timeline from her email, and a short summary appeared in the thread. Her partner Idris liked it and wanted to open the step-by-step work behind it, but he couldn't get in.

That is how Claude Tag (Claude in Slack) handles tasks that use personal connectors, the tools a member adds to their own claude.ai account. Two things come out of a task Lena approved. The results Claude posts to the thread are readable by everyone in the channel, Idris included. Claude's detailed work lives in a session only Lena can open. Idris can read the posted timeline, but the session is Lena's to look through. Any request he makes to Claude in that thread runs with the access an admin applied to the channel, not with her connectors.